**Marking which end customer a Claude request is for**

Suppose a company sells a product built on Claude and serves many outside customers through it. It needs a way to mark each request as belonging to one particular customer. The company does this by assigning every end customer an opaque identifier and attaching that identifier to each request made on the customer's behalf. Anthropic calls this mechanism a user profile.